**The Routines page in Claude Desktop**

The Routines page, part of Code in Claude Desktop, lost its calendar view in v2.110.0, which was released on 2026-09-15. The release notes listed the calendar view as removed and stated that routines would always show as cards. Cards thus became the single layout for routines on that page as of this version.